**Finding the request field behind a `storage_capacity_reached` error**

A developer who meets the code `storage_capacity_reached` in the Claude API's External Storage beta can also see which request field was at fault. External Storage is the API's term for a bucket registered from the organization's own cloud account. Alongside the code, the error details include a string named `field` that points to the request field concerned:

```
field: string
error_code: "storage_capacity_reached"
```

The object holding both values is `BetaStorageCapacityReachedErrorDetails`.